An `ant apply` resource file (`ant` CLI 1.30.0 or later) holds the request body you would send to that kind's create endpoint in the Claude API. An environment is a YAML file in `environments/`, and a memory store is a YAML file in `memory_stores/`. Here is `environments/cloud.yaml`:

```yaml
name: review-env
description: Cloud container with limited networking for review sessions.
config:
  type: cloud
  networking:
    type: limited
    allow_package_managers: true
```